**Q: I'm new to this hardware stuff. What do I have to do to see the floating hearts on the claude-desktop-buddy pet, and why did it get spiral eyes when I picked it up?**

For hearts, approve a prompt quickly. The desk pet in Anthropic's claude-desktop-buddy repository enters the `heart` state, shown as floating hearts, when an approval is given in under 5 seconds. Button A on the front of the device approves a waiting permission prompt.

Spiral eyes and wobbling are the `dizzy` state, which is triggered when you shake the stick, meaning the M5StickC Plus board that runs the firmware. Both states respond to something you do, whereas a state such as `busy` appears when sessions are actively running.